Zero data retention (ZDR) does not cover the MCP connector. This beta Claude Platform feature, which lets the Messages API connect to remote Model Context Protocol (MCP) servers without a separate MCP client, is marked as not eligible for ZDR. Data from requests that use the connector is retained according to standard policy.